Claude's individual plans differ in which usage limits they apply to Claude and Claude Code. Pro and Max each have a five-hour session limit and a weekly limit. Ultra has a weekly limit, and verified Ultra accounts have no five-hour session limit. In addition to the general weekly limit, Max and Ultra carry a separate weekly limit for Fable.